The maintainer of a data notebook assistant is deciding whether to move from Claude Opus 4.7 to a newer Opus model. Every call opens with the same long description of the user's datasets, so the price of repeated text weighs heavily.

Prompt caching bills that repeated prefix as a cache write when it is stored and as a cache hit when it is reused. These Opus models fall into two price groups, per million tokens (MTok).

Claude Opus 5.6 and Opus 5.5 cost $4 for base input, $5 for 5-minute cache writes, $8 for 1-hour writes, $0.20 for cache hits and $20 for output.

Claude Opus 5, 4.8, 4.7, 4.6 and 4.5 cost $5, $6.25, $10, $0.50 and $25 in the same order.

Moving from Opus 4.7 to Opus 5 or 4.8 leaves these rates unchanged, while Opus 5.5 or 5.6 lowers each one.